**Test calls for caching aren't billed, are they? I want to loop my Claude API send-twice check all afternoon while I tweak prompts.**

They are billed. A cache probe, the script that sends one representative request twice to test prompt caching, makes two ordinary Claude API requests, and both spend real tokens. Looping it multiplies that spend by the number of runs. Treat each run as a paid action that needs approval, and run it deliberately: once before a caching change and once after gives you the comparison. The meters it prints, `input_tokens`, `cache_creation_input_tokens`, `cache_read_input_tokens` and `output_tokens`, show what each call consumed. The probe may also execute your project's tools, so use a scratch environment when they mutate state.